**The questions in my Claude Code command display fine, but a teammate couldn't make a selection. I suspect `multiSelect` is set wrong. Is that a plausible cause?**

Yes, it is one of four things to look at. The command-development skill in the plugin-dev plugin of anthropics/claude-plugins-official covers the case where a user can't make a selection in a prompt from AskUserQuestion, the tool that presents multiple-choice questions. Its troubleshooting guide says to ensure the `multiSelect` setting is correct; `multiSelect: true` is what lets someone pick more than one option. The other three checks concern the options themselves: confirm that their labels are clear, verify that their descriptions actually help, and consider whether you are offering too many of them.